Marcus maintains an outbound gateway that forwards only the request headers on an approved list. A colleague's new job will erase documents from Claude projects, and Marcus has to work out which headers to let through.

The job calls Delete project document, a Compliance API endpoint of the Claude API that permanently hard-deletes a project document through `DELETE /v1/compliance/apps/projects/documents/{document_id}`. Two headers are listed for this endpoint. The first is `anthropic-version`, a string. The second is `x-api-key`, also a string, and it is optional.

Marcus adds both names to the list. He also allows `Authorization`, because Anthropic's curl example for the endpoint leaves out `x-api-key` and sends these two headers:

```
anthropic-version: 2026-10-21
Authorization: Bearer $ANTHROPIC_COMPLIANCE_API_KEY
```